**CLAUDE.md Management: how do I start an audit?**

Ask for it in plain language. The audit in the CLAUDE.md Management plugin is handled by a skill named claude-md-improver, and the plugin's Claude marketplace listing gives two phrases that trigger it. The first is:

```
audit my CLAUDE.md files
```

The second is:

```
check if my CLAUDE.md is up to date
```

Saying either one starts the skill, which scans the repository for all CLAUDE.md files, evaluates them against quality criteria and generates a report with scores and grades. The plugin's slash command, `/revise-claude-md`, has a different job: capturing session learnings.